How quickly can a city transit help line move all of its rider chats onto the Claude API? The engineer planning the cutover knows the organization's rate limit for the model and assumes that full volume is available from the first minute.

The ramp limit sets the pace. It caps how fast token usage on a model can grow, and it equals the organization's highest per-minute usage of that model in the recent past plus an increment called a step. In any minute, traffic can reach one step above that recent peak. Successful usage at the higher level raises the peak, and the ramp limit rises with it. The climb ends at the organization's rate limit, which the ramp limit doesn't rise past. The cutover plan should therefore shift chats over minute by minute, adding no more than a step each time.